# Support ticket: "ant: command not found" after building from source

**Reported by Malik.** "I want to run the CLI examples for Claude Managed Agents (beta) on the Claude API from my Linux box. I exported an API key and installed `ant` with Go, yet the shell cannot find it."

```bash
export ANTHROPIC_API_KEY="sk-ant-..."
go install github.com/anthropics/anthropic-cli/v2/cmd/ant@latest
```

**Reply.** Check two things about the Go route. It requires Go 1.26.11 or later. It also puts the binary in `$(go env GOPATH)/bin`, which may be absent from your `PATH`. If so, add it:

```bash
export PATH="$PATH:$(go env GOPATH)/bin"
```

Should your Go version be older, skip the source build. This installer covers Linux, macOS and WSL:

```bash
curl -fsSL https://platform.claude.com/install/ant.sh | sh
```

On macOS there is also `brew install anthropics/tap/ant`.

**Malik.** "`PATH` was the cause. Does `ant` need to be told about my key?"

**Reply.** No. The `ant` CLI and the Claude SDK both read `ANTHROPIC_API_KEY` on their own. Two limits apply. The `export` holds for the current shell session only. And the key handles authentication without replacing the install, so the CLI examples still need `ant` on the machine.

**Malik.** "A colleague is on Windows. What should she do?"

**Reply.** She can open Windows Subsystem for Linux (WSL) and run the curl command there. If she authenticates with `ant auth login` inside WSL, her code has to run inside WSL too, because that is where it will find the sign-in.

**Status:** resolved.